Swapping one customer-managed encryption key (CMEK) for another on an existing Claude workspace isn't possible. Take a team that attached one key to a workspace and later wants a second key in its place. That team has to create a new workspace for the second key, since the original workspace's key is not replaceable. If it tries the swap anyway, the refusal says the workspace "already has a different external key attached."